Sometimes a launch review turns up an issue that a line item cannot cover. For that case, Product Legal, a plugin in the Claude marketplace, offers a closer look at one feature or product area. The look takes the form of a structured analysis asking what might go wrong, with what likelihood and how severely. This deeper assessment is the `feature-risk-assessment` skill.